# Comparing tool error codes in the Claude Messages API (beta)

Several tool result blocks in a beta Claude Messages API response (`POST /v1/messages`) report failure by placing an error object in their `content` field. Each object has a `type` and an `error_code`, and the allowed codes differ by tool. This table covers five error objects.

| `error_code` | Web search | Advisor | Code execution | Bash | Text editor |
|---|---|---|---|---|---|
| `unavailable` | yes | yes | yes | yes | yes |
| `too_many_requests` | yes | yes | yes | yes | yes |
| `invalid_tool_input` | yes | no | yes | yes | yes |
| `execution_time_exceeded` | no | yes | yes | yes | yes |
| `max_uses_exceeded` | yes | yes | no | no | no |
| `query_too_long` | yes | no | no | no | no |
| `request_too_large` | yes | no | no | no | no |
| `prompt_too_long` | no | yes | no | no | no |
| `overloaded` | no | yes | no | no | no |
| `model_not_found` | no | yes | no | no | no |
| `output_file_too_large` | no | no | no | yes | no |
| `file_not_found` | no | no | no | no | yes |

In column order, the object types are `web_search_tool_result_error`, `advisor_tool_result_error`, `code_execution_tool_result_error`, `bash_code_execution_tool_result_error` and `text_editor_code_execution_tool_result_error`.

A shared handler can cover `unavailable` and `too_many_requests`, because all five objects use them. The four codes of code execution form a base set: bash adds `output_file_too_large`, and the text editor adds `file_not_found`.

An error is only one of the shapes each block can hold. A `code_execution_tool_result`, which has a `tool_use_id`, may instead contain a `code_execution_result` or an `encrypted_code_execution_result`. A `text_editor_code_execution_tool_result` may instead contain a view result, a create result or a str_replace result.